The archive operation, `POST /v1/agents/{id}/archive`, retires an agent in Claude Managed Agents, where an agent is the stored configuration (model, system prompt, tools, MCP servers, skills) that sessions reference. Agents have no `delete`, which leaves archiving as their only end-of-life operation. It works in one direction, with no unarchive call, and afterwards no new session can reference the agent. Never archive a production agent as routine cleanup.